**`/plugin marketplace` in a Claude Code session**

`/plugin marketplace` (alias `market`) does nothing visible by itself in an interactive Claude Code terminal session; it needs a subcommand.

```text
/plugin marketplace add [source]
/plugin marketplace list
/plugin marketplace update [name]
/plugin marketplace remove [name]
```

`add` adds the given marketplace and reports the result, or opens the **Add marketplace** input when given nothing. `list` prints your marketplace names inline. `update` and `remove` (also `rm`) open the **Marketplaces** tab and, when you supply a name, refresh or remove that marketplace there.